**Q: Someone told me that at Ramp most agent sessions aren't even started by people anymore. That sounded exaggerated to me. Is it true?**

It matches what Ramp's CTO said about Inspect, the company's internal background agent. Rahul Sengottuvelu told Boris Cherny in Anthropic's Office Hours series that "more Inspect sessions are coming from automations than humans at this point."

He explained that each automated session begins with some sort of trigger. Sometimes the trigger is a schedule set for a certain time of day, and sometimes it comes from another external system. A session then kicks off, and it sometimes notifies people in channels or by direct message.